Appointment reminders at a chain of veterinary clinics come from a PHP application. Its developer wants Claude to draft them through the company's AWS account and had planned to shell out to a script in another language. The Anthropic PHP SDK makes that unnecessary, because it calls Amazon Bedrock's `bedrock-runtime` endpoint itself. `Bedrock\Client::withCredentials` takes the access key, secret key, region and session token:

```php
<?php

use Anthropic\Bedrock;

$client = Bedrock\Client::withCredentials(
    accessKeyId: getenv('AWS_ACCESS_KEY_ID'),
    secretAccessKey: getenv('AWS_SECRET_ACCESS_KEY'),
    region: 'us-west-2',
    securityToken: getenv('AWS_SESSION_TOKEN'),
);

$message = $client->messages->create(
    maxTokens: 256,
    messages: [['role' => 'user', 'content' => 'Draft a vaccination reminder for a cat.']],
    model: 'global.anthropic.claude-opus-4-6-v1',
);
echo $message->content[0]->text;
```

The reply is in `$message->content[0]->text`. This model is Claude Opus 4.6, and models numbered 4.6 or lower don't support API version `2026-10-21` on Bedrock. The latest SDK sends that version by default, which can produce a 400 error, so she pins the last major SDK version before it.